**OIDC token events of the Claude Code agent proxy**

`ccr_agent_proxy_anthropic_oidc_token_minted` is recorded in the Claude Compliance API feed once per fresh short-lived identity token that the Claude Code agent proxy mints for an anthropic_oidc credential. `ccr_agent_proxy_anthropic_oidc_token_exchanged` is recorded once per call exchanging a minted token for short-lived credentials in the organization's own cloud. It applies only to exchange targets such as "aws" and "gcp", because the "direct" target has no exchange step. A request served from the proxy's token cache mints nothing, and one served from its exchanged-credential cache exchanges nothing, so the matching event is not recorded. Per-request detail is in the agent proxy network events.